**`.stats.yml` shows up as modified on my feature branch of anthropic-sdk-python. Commit it or leave it out?**

Leave it out. The repository's CLAUDE.md says not to commit `.stats.yml`, or other generator-owned files, from a feature branch. The reason it gives is that they conflict with the next codegen push.

Some background on those terms: most of the Anthropic SDK for Python is generated from the OpenAPI spec, and a codegen push brings in new output from that generator. The guide lists both `.stats.yml` and `.github/workflows` as generator-owned and tells contributors to avoid editing them, because the next codegen push rewrites them and a change tends to conflict.